**A chart-rendering tool and its pile of old images**

An agent whose tool renders a chart on each step accumulates images. Deleting them on the client edits the conversation and triggers `media_stripped` in the Claude API's preserved thinking check on replayed `thinking` blocks. Reach for a `file_id` here only if the bytes would drift. The arrangement that works is letting server-side context editing do the clearing, which is possible when each chart comes back inside the rendering tool's own `tool_result`.